# Checklist: building a runner image for a Claude Code self-hosted environment

Work through this list before shipping the image for runners that execute Claude Code cloud sessions. Self-hosted environments are in public beta on Team and Enterprise plans.

- [ ] **Pick the seed directory.** Session config is seeded from the host's `~/.claude/` unless `SELF_HOSTED_RUNNER_HOST_CONFIG_DIR` points somewhere else. If sessions should inherit nothing from the host's config directory, aim the variable at an empty directory.

- [ ] **Install `python3` and Claude Code v2.1.229 or later.** Hooks supplied by Anthropic's control plane run `python3`, and runners on older versions ignore them.

- [ ] **Keep your files out of `~/.claude/hooks/.ccr-launcher/`.** Nothing there is seeded. Inside each session's config directory, `hooks/.ccr-launcher/` is reserved for supplied hook scripts and recreated per session. They are registered through a separate file passed with `--settings`, so your `settings.json` and `hooks/<name>` scripts stay as you wrote them.

- [ ] **Include skills that account downloads won't cover.** A person who starts their own session gets the skills enabled on their claude.ai account. Two kinds of session don't: a cloud scheduled task run lacks its owner's skills, and a session whose model requests go to Bedrock or Agent Platform downloads no skills. Put what they need in the image, or in the repository's `.claude/skills/` for sessions outside a project thread.

- [ ] **Don't rely on the image to instruct PR Steward.** In a PR Steward session, Claude Code skips every `CLAUDE.md` and rules file on the runner, including those in the repository's checkout. Commit its instructions to the repository's default branch, where PR Steward reads them.